A ferry operator answers timetable questions with Claude from a C# harbor kiosk, a Java booking backend and a Ruby staff tool. The developer moving all three from Amazon Bedrock to Claude Platform on AWS has been guessing library names by swapping one word for another.

The exact packages for Claude Platform on AWS outside Python are:

| Language | Package |
| --- | --- |
| TypeScript | `@anthropic-ai/aws-sdk` |
| C# | `Anthropic.Aws` |
| Go | `github.com/anthropics/anthropic-sdk-go/v2/aws` |
| Java | `com.anthropic:anthropic-java-aws` |
| Rust | `anthropic --features aws` |
| PHP | `anthropic-ai/sdk` |
| Ruby | `anthropic` |

The kiosk takes `Anthropic.Aws` and the backend takes `com.anthropic:anthropic-java-aws`. The Ruby tool keeps `anthropic`, because Ruby and PHP use the same package name on Bedrock and on Claude Platform on AWS. Each service still moves to the platform-specific client, which is in beta.